**Q: I've only ever installed Claude Code plugins from `claude-plugins-official`. What's the full sequence for one that lives in its author's own catalog?**

It takes two commands in a Claude Code session, in this order:

```
/plugin marketplace add <owner>/<repo>
/plugin install <plugin>@<marketplace-name>
```

The first adds the author's repository as a third-party marketplace, which is a plugin catalog published outside Anthropic's marketplaces. The second installs the plugin from that catalog. You haven't needed the first step so far because Claude Code adds the official marketplace for you by default.

For `<marketplace-name>`, use the name Claude Code prints after the add step. Anthropic doesn't review third-party marketplaces, so read the "Plugin security and trust" guidance before running the first command.